# Questions and Answers: Finding the Managed Agents MCP Server

**I looked in `managed_agents/cma-mcp` in anthropics/claude-cookbooks. Where did the example go?**
It moved. The Managed Agents MCP server, an example for Anthropic's Claude Managed Agents hosted runtime, now lives in the Claude Quickstarts repository at `claude-quickstarts/managed-agents/mcp-server-typescript`.

**Did the Managed Agents notebooks move too?**
The claude-cookbooks repository keeps the notebook demos. The MCP server left because it is a runnable app and not a notebook, and Anthropic places runnable apps in anthropics/claude-quickstarts.

**Is the folder still called `cma-mcp`?**
No. In its new repository the directory is `mcp-server-typescript`.

**Does the new directory affect my stdio registration?**
That depends on how you registered it. The stdio server is one of the example's two transports, alongside the HTTP server. If you registered it with an absolute path, you have to register it again from the new location.

**Will the tools behave differently?**
All nine tools work the same way after the move, and the same holds for both transports. The directory name is one of five setup details that changed.

**Can I still see the code as it was in claude-cookbooks?**
Yes. The final version that lived there is at commit `6b671ef`, in `managed_agents/cma-mcp`:

```
https://github.com/anthropics/claude-cookbooks/tree/6b671ef60ada2a8d3b0c07cadb424172da5135f5/managed_agents/cma-mcp
```